For a year after the release of the Model Context Protocol (MCP) specification version that first marks them deprecated, each new specification version still carries Roots, Sampling and Logging in fully working form. The version that starts this one-year count was expected in June 2026. It is defined as the version that includes SEP-2577, the deprecation proposal created on 2026-04-14.